**Q: My understanding is that commerce agent evals mostly score the text the agent writes back to the customer. Does commerce-evals work that way?**

It does not. The commerce-evals skill in the commerce-builder plugin (anthropics/commerce-agents) grades the final tool arguments and the state they produced. That means the ids on the last presentation call, the fields on the staged change, and the cart and the memory store after the turn. The reply's wording is graded only for strings that must or must not appear. The case's `expected` block has a key for each direction:

```json
"reply_includes": ["..."],
"reply_omits": ["..."]
```